**Enabling the Compliance API from the command line**

To switch on the Compliance API for an organization from a shell, send a JSON body to `api.anthropic.com` with an `Authorization: Bearer` header that holds the API key:

```bash
curl https://api.anthropic.com/v1/organizations/compliance_settings \
    -H 'Content-Type: application/json' \
    -H 'anthropic-version: 2026-10-21' \
    -H "Authorization: Bearer $ANTHROPIC_API_KEY" \
    -d '{"state": {"type": "enabled"}}'
```

The `anthropic-version` line, shown with the value `2026-10-21`, may be omitted. This curl command is a POST request to the Claude API endpoint called Update Compliance Settings.